**Which configuration lines to rewrite when upgrading from 0.1.0**

Anyone rewriting string settings as objects should search for a short list of attributes. `state` changed on `anthropic_compliance_settings`. `settings.guest_policy` and `settings.reply_mode` changed on both Claude Tag types, `anthropic_beta_claude_tag_slack_channel` and `anthropic_beta_claude_tag_slack_workspace`. Both agent types, `anthropic_beta_agent` and `anthropic_beta_bedrock_agent`, changed `model.effort`, all `permission_policy` settings and `user_input` under `web_fetch.url_sources`, and `anthropic_beta_agent` also changed `inline_agents` under `multiagent`. These are the writable settings converted by version 0.2.0 of the Anthropic Terraform provider.